The 4D Framework for AI Fluency (Delegation, Description, Discernment and Diligence) builds on skills that teachers already use. Description, communicating effectively with AI systems, is very similar to lesson planning, where a teacher defines outputs, steps and success criteria. Discernment, critically evaluating AI's work, is very similar to evaluating student work and curriculum materials. These skills transfer directly, with AI as a new collaborator.